A plant nursery's catalog assistant lives in one long session and launches a bulk job whenever a supplier sends a new price list. The developer, fearing a lifetime quota, opens a fresh session after every tenth job.

That rotation isn't needed for this reason. The bulk jobs are dynamic workflow runs in Claude Managed Agents (beta), which an agent starts for work with many pieces, and a session has no limit on runs over its whole life. The cap is on runs open at once: 10 per session by default, set by the server and not configurable.

Idle runs count toward those 10. A run paused by an interrupt or by the session budget stays open and keeps its place. The figure to track is runs that haven't yet sent `workflow_run.status_ended`. To free a place, ask the agent to stop a run or wait for one to end, though a paused run might not end by itself.